**An error that mentions the credentials file**

A field technician at a solar installer receives a replacement laptop, opens Claude Desktop, and gets an error that names a Google credentials file. His old laptop never showed it.

The company runs Claude Desktop on 3P with Claude Models on Google Cloud (Anthropic managed), the Claude API operated by Anthropic and billed through Google Cloud. It authenticates with the credentials file method, in which IT distributes a Google credentials file to devices.

When an error names that file, the check is whether the file exists at that path on the device. IT looks at the path in the message and confirms that the file is there on the new laptop. If the connection is configured in the Enterprise Admin Console, the credentials file path must exist on every device.